**Navigating a long Claude Code transcript: jump keys and searchable labels**

A long session in Claude Code's screen reader mode can be crossed in two ways: by turn, with a terminal key, or by message type, with a scrollback search.

Moving by turn relies on OSC 133 shell-integration markers, which Claude Code emits at turn boundaries for the terminal's jump-to-previous-prompt key to use. Support varies by terminal.

| Terminal | How to move between turns |
| :- | :- |
| iTerm2 | Cmd+Shift+Up |
| VS Code terminal on Windows | Ctrl+Up |
| VS Code terminal on macOS | Cmd+Up |
| Windows Terminal | No default key; bind `scrollToMark` in its settings |
| Kitty, Ghostty | See the terminal's documentation for its key |
| macOS Terminal | Doesn't act on the markers; search for `you:` |
| WezTerm | Claude Code emits no markers; search for `you:` |

Moving by message type uses the label at the start of every message, which the screen reader also speaks. Pick the search term from what you want to find.

| Looking for | Search for |
| :- | :- |
| Something you wrote | `you:` |
| A reply from Claude | `claude:` |
| Claude's thinking | `thinking:` |
| A file edit, command run or other tool activity | `tool:` |
| A failed tool | `tool error:` |
| A conversation error, such as a failed API request | `error:` |
| A Claude Code warning, such as a switch to a fallback model | `warning:` |
| A permission prompt awaiting an answer | `Permission Required:` |
| The session cost summary at exit, if the account shows costs | `Cost:` |